Priya maintains a test suite for a logistics company and wants a coding agent to work on failing tests overnight. One test is flaky, and she worries that the agent will retry it until morning. An unattended agent has no natural stopping point on cost, and without a ceiling she would learn the total from the invoice.

Claude Managed Agents handles this with a session budget, an enforced spend cap on a single session. Priya sets a maximum list cost in the `budget` field when she creates the session through `sessions.create`, using the `managed-agents-2026-04-01` beta header. When the tracked cost reaches the cap, the session goes idle with the stop reason `budget_reached`. The same cap suits a research task with web search that might drift into another hundred fetches. She has to set it at creation, because a session created without a budget can never gain one.